Which API you use decides how much platform choice you have for running `claude-opus-5-6` at up to 2.5x higher output tokens per second. A Messages API integration can sit on either variant of Claude Models on Google Cloud, Anthropic managed or Google managed. An agent in Managed Agents has one option, Claude Models on Google Cloud (Anthropic managed). In both cases the feature being enabled on Claude Opus 5.6 is fast mode, and Google Cloud is the only place that lists it.